**Q: I'm new to this and putting together a short briefing for my manager. What kinds of work does Anthropic suggest Claude for when it's used through Microsoft Foundry?**

Anthropic's Claude in Microsoft Foundry page presents four use cases: coding, customer support, productivity and financial analysis. Each comes with a short description from Anthropic. Coding covers complex engineering tasks. Customer support includes ticket triage, complex inquiries and multi-step support workflows. Productivity means extracting information from business emails and documents, and categorizing and summarizing survey responses. Financial analysis runs from entry-level analysis to advanced predictive modeling. In your briefing, attribute these descriptions to Anthropic, since they are the company's own claims.